Formal review of a SEP, a Model Context Protocol (MCP) proposal, takes place at a regular Core Maintainer meeting during the review window, according to SEP-3398 (accepted 2026-10-14). Two weeks ahead, release managers select ready proposals with Core Maintainers and publish the agenda and links. In the week before, reviewers comment asynchronously while authors and sponsors respond. At the meeting, the author, Working Group lead, or designated Core Maintainer presents. A recorded vote follows, and the outcome and required follow-up appear on the SEP PR and in the review queue.